**Q: I remember Claude Opus 3 having data into 2024. Am I misremembering?**

Yes, the date is earlier than that. Claude Opus 3 was trained on data up until August 2023. Of all the models whose training dates the Claude Help Center lists, Opus 3 has the oldest knowledge cutoff, which is the date where a model's training data ends. The next earliest is Claude Haiku 4.5, at July 2025, almost two years later. Claude Opus 3 may be unaware of events or information from after August 2023, and that includes all of 2024, so its answers about that period may not be accurate.